**Letting a service account work in a team's workspace**

A service account in a Claude Console organization holds workspace roles the way a person does, so access to a team workspace comes from an explicit grant. With the Claude Admin API in Python (`anthropic` 1.1.0 or later, authenticated with an `org:admin` OAuth token, not an Admin API key), the grant is made by `service_accounts.workspaces.add`. A brand-new account can briefly return 404, so retry after a pause:

```python
import time
import anthropic

for attempt in range(6):
    try:
        grant = client.beta.organization.service_accounts.workspaces.add(
            service_account.id, workspace_id=workspace.id, workspace_role="workspace_developer"
        )
        break
    except anthropic.NotFoundError:
        if attempt == 5:
            raise
        time.sleep(5.0)
```